**Q: Sanity check on my forecast: three Standard and two Premium seats on Claude Team, with a new hire getting a Premium seat next week. What API credit should I put down?**

Enter $260 USD for the current billing month and $360 USD for the next one. Today's figure comes from three Standard seats at $20 USD each ($60 USD) plus two Premium seats at $100 USD each ($200 USD), pooled into one balance of Claude API credits.

The new hire's Premium seat adds $100 USD, but it raises the next month's credit, not this month's. Every monthly credit on a Team plan is based on the seats present at the start of that billing month, so a seat added partway through counts from the following month. As you add more people, remember that the pooled balance is capped at $500 USD.